To see how often developers accept or reject the changes that Claude Code suggests, a team can watch code editing tool permission decisions, which telemetry exposes as `claude_code.code_edit_tool.decision`. To follow overall adoption and frequency of use, it can count the CLI sessions started, exposed as `claude_code.session.count`. The Claude Code ROI guide filters the decision metric for acceptances in its pseudocode, where `developerId` is `user.account_uuid`:

```
sum(claude_code.code_edit_tool.decision{decision="accept"}) by (developerId)
```